`tool_use` and `pause_turn` are the only two `stop_reason` values on which a streaming loop over the Claude TypeScript SDK's beta tool runner should continue when the turn holds a tool call. Read the value after `finalMessage()` and stop on anything else. A cut-off input may still satisfy the schema, and `@anthropic-ai/sdk` releases before 0.121.0 execute that turn's tools regardless. In the code, `messageStream` is one iteration of the runner.

```typescript
const message = await messageStream.finalMessage();
const hasToolUse = message.content.some((b) => b.type === "tool_use");
if (hasToolUse && message.stop_reason !== "tool_use" && message.stop_reason !== "pause_turn") {
  throw new Error(`stopped on ${message.stop_reason}`);
}
```